The alerting rule for a board-game rules helper assumes that any trouble with the company's encryption key will show up at once as failed Claude requests. Its developer treats a clean error graph as proof that the key is healthy.

That check can lag by an hour. With a customer-managed key (CMEK), Anthropic encrypts a workspace's data using a key held in the customer's own key management service. A Claude Platform workspace can lose use of it in two ways: the key is revoked or disabled, or the service can't be reached. Either way, requests can keep succeeding for up to an hour and fail afterward. For a revoked or disabled key, that pattern applies if the key has taken effect, which can take up to a day on a workspace already serving traffic.

CMEK access comes with Enterprise Frontier Safeguards (beta) or Enterprise Data Controls.